A museum educator has twelve pages of notes for a Saturday session on local history. She wants slides that move for the room, and she also needs something she can hand to the print shop for people to take home.

Cue — Beyond Slides, a plugin listed in the Claude marketplace, covers both needs. Its listing describes it as turning notes into animated presentations, pitch decks and workshop slides, and it adds that the plugin also supports print-ready documents. Her notes are the starting material, the workshop slides are one of the named outputs, and the handout falls under print-ready documents.

To get it, she opens the plugin's page at claude.com/marketplace/plugins/cue-beyond-slides and selects Add to Claude, which opens in a new tab.